**Code review: a shell script that fetches a Claude API federation rule**

The pull request adds a call to Get Federation Rule, the Claude API endpoint that returns one federation rule (an authorization rule linking an external OIDC identity to Anthropic) by its ID.

```bash
# ADMIN_API_KEY holds the organization's Admin API key
curl https://api.anthropic.com/v1/organizations/federation_rules/$FEDERATION_RULE_ID \
    -H 'anthropic-version: 2026-10-21' \
    -H "Authorization: Bearer $ADMIN_API_KEY"
```

**Blocking: wrong kind of credential.** The URL is correct, since it matches `GET /v1/organizations/federation_rules/{federation_rule_id}`. The credential is the problem. This endpoint does not accept Admin API keys, and it requires an OAuth access token that has the `org:admin` scope.

**Where the token should come from.** Either of two routes supplies it. One is running `ant auth login --scope org:admin`, and the other is a workload identity federation rule. Please pick one and state the choice in the script's comment.

**Suggested version.** The variable name below is this reviewer's choice, made so that nobody pastes a key into it:

```bash
# ORG_ADMIN_TOKEN holds an OAuth access token with the org:admin scope
curl https://api.anthropic.com/v1/organizations/federation_rules/$FEDERATION_RULE_ID \
    -H 'anthropic-version: 2026-10-21' \
    -H "Authorization: Bearer $ORG_ADMIN_TOKEN"
```

Anthropic's own curl example names the variable `$ANTHROPIC_API_KEY`, but the value behind it still has to be the `org:admin` OAuth access token.

**Non-blocking: headers.** A teammate asked whether the script is missing `anthropic-beta`. It is not, because that header, an array of `AnthropicBeta` values, is optional on this endpoint. The `anthropic-version` string is optional as well, and keeping it at `2026-10-21` matches the example.